**I assumed the analytics API only covered chat and Claude Code. Do we have to track Claude Design some other way?**

No, Claude Design activity is reported too. Each row from List User Activity (`GET /v1/organizations/analytics/users`, Claude Enterprise plan, API key with the `read:analytics` scope) has a `design_metrics` object with four fields: `distinct_projects_created_count`, `distinct_projects_used_count` (Claude Design projects the user worked in), `distinct_session_count` and `message_count` (messages sent in Claude Design sessions). Two of them, `distinct_projects_used_count` and `distinct_session_count`, are approximate in date-range mode with a typical error under 2%, and they come back null on aggregated rows where a distinct count cannot be computed.